**Starting a new tunnel integration on the Claude API**

Tomasz is a backend developer asked to build an internal tool that works with his company's MCP tunnels. Nothing exists yet. He finds a snippet that calls `GET /v1/organizations/tunnels` and considers copying it.

He should not start there. That Admin API endpoint is deprecated and will be removed after a migration window. New integrations should use `/v1/tunnels` on the Claude API, which supersedes it. A request to the replacement needs two things:

- the header `anthropic-beta: mcp-tunnels-2026-06-22`
- a WIF token that carries the `workspace:manage_tunnels` scope

The older values in the snippet, the `mcp-tunnels-2026-05-19` beta header and the `org:manage_tunnels` scope, belong to existing integrations on the deprecated endpoint. Tomasz writes his tool against `/v1/tunnels` with the 2026-06-22 header and the `workspace:manage_tunnels` scope from the first commit.